Session saving warnings are notices that Claude Code displays when it isn't saving your session transcript. They sit on a persistent line below the input box. The session itself keeps working while one is shown; the warning tells you that the session may be missing from `--resume` later. Examples include `Transcript writes are failing` and the notices that begin with `Transcript saving is off`.